Caffeine is a connector for Claude, listed in the Claude marketplace at claude.com/marketplace/plugins/caffeine. Its tagline reads: "Describe an app and Caffeine builds, deploys, and hosts it — no servers, no setup." The connector links Claude to Caffeine, an AI app builder, so that a user can create and manage web apps from a conversation. Using it requires a caffeine.ai account.